`resources` in the deployment object returned by the Claude Managed Agents beta endpoint `POST /v1/deployments` lists what is attached to each session created from the deployment. Entries have one of three types: `github_repository`, `file` or `memory_store`. The array echoes the input of the request with write-only credentials removed. For a GitHub repository, the `authorization_token` used to clone it is write-only and is never returned, so a returned entry looks like this:

```json
"resources": [
  { "type": "github_repository", "url": "https://github.com/example-org/reports" }
]
```